Between calls, a managing director typed the deal-modeling command on his laptop and pressed enter without naming either company. He wondered whether he had to start over with the names included.

The `/merger-model` command, part of the Investment Banking plugin in Anthropic's anthropics/financial-services GitHub repository, covers both cases. Its instructions to Claude say: "If acquirer and target are provided, use them. Otherwise ask the user for deal details." The acquirer is the buying company, and the target is the company being bought.

Since the director supplied no names, the command directs Claude to ask him for the deal details, and he can answer in the conversation. Had he written the names after the command, following its hint "[acquirer] acquiring [target]", the command would have directed Claude to use them for the merger consequences analysis it builds.